# How to publish a whole directory as a Claude skill with Terraform

A Claude skill is a directory with a `SKILL.md` at its root. In the Anthropic Terraform provider, the `anthropic_beta_skill` resource needs a `file` block for every file, because each new version holds only the declared files. A dynamic block generates those declarations from a folder on disk.

1. Put all of the skill's files in one top-level directory with `SKILL.md` at its root. The provider's documentation uses `runbooks` as the example directory.
2. Check that the directory's name matches the `name` written in `runbooks/SKILL.md`.
3. Declare the resource with a `dynamic "file"` block that iterates over the directory:

```terraform
resource "anthropic_beta_skill" "from_directory" {
  dynamic "file" {
    for_each = fileset(path.module, "runbooks/**")
    content {
      path   = file.value
      source = "${path.module}/${file.value}"
    }
  }
}
```

4. Apply the configuration, which publishes every file under `runbooks/`.

Each generated block uses `file.value` as the file's `path` inside the skill and points `source` at the same file on disk. The `source` attribute is intended for binary or large files, and Terraform state keeps only the SHA-256 of a file uploaded this way. Those hashes appear in the read-only `source_sha256` map, written as lowercase hex and keyed by each file's `path`.

After the first apply, changing a file in the directory publishes a new version of the skill. Renaming has a different effect: changing the `name` in `SKILL.md` together with its directory replaces the skill, and the replacement deletes every published version.